**Safe to cache Safety Case files as write-once objects?**

*I assumed each file in `review-cases/` is immutable, so I read it once, cache it and treat every event as a new case.*

That assumption will give you stale data and duplicate tickets. In Enterprise Frontier Safeguards (beta), Anthropic updates a Safety Case file in place, for example when the case closes. On Amazon S3, an Amazon EventBridge rule can therefore match the same file more than once. Read `status` from the file each time a match arrives.

In-place updates also limit what you may do to the object. Don't move or edit it, and don't delete it while `status.type` is `open`. If Anthropic can't find a valid file, it doesn't write a closed one.